A `file` resource in a Managed Agents deployment mounts a file that was already uploaded via the Files API into each session's container. It is one entry type of the `resources` array in the beta Claude API request `POST /v1/deployments`. The `file_id` field identifies the uploaded file, and the optional `mount_path` field chooses its location, which defaults to `/mnt/session/uploads/<file_id>`.

```json
"resources": [
  {"type": "file", "file_id": "<file_id>"}
]
```